A finance analyst at a logistics company has to explain last quarter's AI spending pattern to her director. A single total will not do, because the director wants to see how the organization's consumption splits up over a stretch of dates.

The Claude API has a beta organization analytics endpoint for this job, named "Get Token Usage By Dimension". It returns token usage across a date range, broken out by dimension, which gives the analyst separate rows to compare where she would otherwise have one figure. The endpoint is called with the HTTP method GET:

```
GET /v1/organizations/analytics/usage
```

The dimensions that the rows are broken out by are the ones listed in `group_by[]`. The endpoint reports token usage, so the analyst should present its numbers as tokens. It belongs to the beta part of the API.